Every few weeks a delivery manager at a design software studio assembles a summary of team output by hand, and her team already uses Linear. She would like the summary produced automatically. The Claude Code ROI Measurement Guide, a guide to measuring return on investment for Claude Code in the GitHub repository anthropics/claude-code-monitoring-guide, has an automated reporting part that integrates with Linear to produce productivity reports. Two files in the repository serve her purpose. `report-generation-prompt.md` is a prompt template for generating productivity reports, and `sample-report-output.md` holds example automated reports. She can open the sample first to see what a finished report looks like and judge whether it fits her meetings, then use the prompt template to generate reports for her own team.